In an agent loop that makes many searches and page fetches on the Claude API, the response can carry result blocks that have already been consumed. Leaving them out became possible on June 11, 2026, without a beta header. The request uses `web_search_20260318` for the web search tool or `web_fetch_20260318` for the web fetch tool, and the parameter that these versions added for the purpose is `response_inclusion`.